One availability entry for on-demand compaction covers three platforms: Claude Models on Google Cloud (Anthropic managed), Claude Models on Google Cloud (Google managed) and Microsoft Foundry (hosted on Anthropic). On each, the API is the Messages API, the status is Beta, and the supported models are identical. The feature lets an application send a conversation with the `compaction` parameter and receive a summary to continue from. Microsoft Foundry (hosted on Azure) is outside this group and has its own, shorter model list.